**How do I permanently get rid of a widget Claude made for my Android home screen, and what else goes with it?**

Open the widget's page by tapping the widget outside its buttons or tapping it in Artifacts. Tap the menu at the top, then "Delete widget." The deletion can't be undone, and it reaches beyond that one phone: it removes the widget's artifact and its copies on your other devices. It usually also deletes the widget's scheduled task, together with the past runs and their chats. If the task remains, delete it under Scheduled. Claude-made widgets in Claude for Android are in beta on the Pro, Max and Ultra plans.